Streaming for the Claude Messages API, which returns a response incrementally, supports these models:

- Fable: `claude-fable-5-2`, `claude-fable-5-1`, `claude-fable-5`
- Mythos: `claude-mythos-5-2`, `claude-mythos-5-1`, `claude-mythos-5`, `claude-mythos-preview`
- Opus: `claude-opus-5-6`, `claude-opus-5-5`, `claude-opus-5`, `claude-opus-4-8`, `claude-opus-4-7`, `claude-opus-4-6`, `claude-opus-4-5-20251101`
- Sonnet: `claude-sonnet-5-6`, `claude-sonnet-5-5`, `claude-sonnet-5`, `claude-sonnet-4-6`
- Haiku: `claude-haiku-5-5`, `claude-haiku-4-5-20251001`

That makes twenty supported model IDs across the five model families.